**Can someone show a full MCP tool call with a trace attached?**

*I'm new to MCP and unsure whether the tracing value goes inside the tool's arguments or somewhere else.*

In the example from SEP-414, a Model Context Protocol (MCP) proposal created on 2025-04-25, it goes in `params._meta`, beside `name` and `arguments` rather than inside `arguments`. Here is that `tools/call` request:

```json
{
  "jsonrpc": "2.0",
  "id": 2,
  "method": "tools/call",
  "params": {
    "name": "get_weather",
    "arguments": {
      "location": "New York"
    },
    "_meta": {
      "traceparent": "00-0af7651916cd43dd8448eb211c80319c-00f067aa0ba902b7-01"
    }
  }
}
```

`traceparent` is a W3C Trace Context key used to propagate OpenTelemetry trace context. The example is non-normative, meaning that it illustrates the convention and does not itself set requirements.